To follow shared content in Custom UI mode on Zoom Windows Meeting SDK v6.7.2.26830, an app handles three events. The start of receiving shared content arrives as `onSharingContentStartReceiving()`. A changed share source, or the closing of sharing, arrives as `onSharingSourceNotification(unsigned int nShareSourceID)`. Window messages from the share render's child HWND arrive as `onWindowMsgNotification(UINT uMsg, WPARAM wParam, LPARAM lParam)`. The Zoom plugin's Virtual Method Implementation Guide identifies these as the three required methods of `ICustomizedShareRenderEvent`.